When a Slack channel no longer needs Claude to call a billing service with a stored key, access through that key can be ended within about a minute. The step is irreversible, and no response from the Claude Tag API contains the secret, so re-creating the credential takes a copy that you kept yourself. The action is deleting the credential from its Claude Tag Bundle, either with the Claude Tag API (in beta, for Claude Enterprise organizations only) or, for a read-only credential, in claude.ai.